A participant in a cardiology trial becomes dizzy. She has a long-standing illness, caught a cold last week, takes another medicine, and had a study procedure that morning. The cardiologist writing up the event asks what he has to weigh before saying whether the trial product played a part.

The NIH/FDA protocol template in the clinical-trial-protocol skill (Anthropic's anthropics/healthcare repository) lists the kinds of causes, or etiologies, that an evaluation of relatedness must consider: the natural history of the underlying disease, concurrent illness, concomitant therapy, study-related procedures, accidents, and other external factors. Her illness, the cold, the other medicine and the procedure each fall under one of these. Having many alternatives does not remove the product from consideration, because the template also states: "In a clinical trial, the study intervention must always be suspect."